The equipment rental firm where Hana works has started offering maintenance contracts, and the customer system has nowhere to record them. She needs a new place for contract data, a mandatory renewal date, a clearer name on one confusing field, and an outdated screen arrangement switched off.

Each of these falls under the customization capability of the Zoho CRM connector for Claude. As its listing in the Claude marketplace describes it, Claude can create custom modules and fields in Zoho CRM. It can adjust field properties such as label and required status. It can also manage page layouts, including activating or deactivating them. Hana could ask Claude to create a contracts module, add a renewal date field and mark it required, change the label on the confusing field, and deactivate the old page layout.